**Q: I thought `AnthropicBedrock` falls back to `us-east-1` if you don't set a region. Our container never set one and now it errors. What happened?**

That fallback ended with Anthropic Python SDK 1.0 on August 20, 2026. From that version, `AnthropicBedrock` raised an error when no AWS region was configured, rather than defaulting to `us-east-1`. Configure a region explicitly; if you relied on the old default, that region is `us-east-1`.

While you're in there, look for a second 1.0 change that affects async code. Results from `.with_raw_response` on the async client began to require awaiting the parse step:

```python
# response: a .with_raw_response result from the async client
parsed = await response.parse()
```